A product designer at an events startup wants meetings to appear inside the company's Linux kiosk app with fully branded controls. The developer she works with has so far only fetched a meeting link from Zoom's API, and the two are unsure where to begin.

The first check in the Zoom plugin's "Meeting SDK Linux 5-Minute Preflight Runbook", from Anthropic's `knowledge-work-plugins` GitHub repository, addresses this. It says to confirm that the project is a Meeting SDK embed path for Linux, and not only a REST `join_url`, which is the link the developer already has.

On the branding question, the runbook advises choosing the default or full UI first and moving to a custom UI only after joining and starting meetings is stable. If the team builds through a wrapper platform such as Web, React Native or Electron, the runbook says extra runtime and bridge checks are required.